A principal investigator reviewing a trainee's figure notices that every cell in the new dataset carries one identical cell type name. She asks what would make an automated annotation collapse like that.

The trainee used scANVI label transfer, which embeds an annotated reference and an unannotated query in a shared space and transfers labels probabilistically. According to the label transfer reference in the scvi-tools skill of Anthropic's bio-research plugin, the issue called "All same prediction" happens when the query is too different. The listed solution has two parts: check data quality, and try a different reference.

In the workflow of `label_transfer.md`, the labels come from this line:

```python
adata_query.obs["predicted_cell_type"] = scanvi_query.predict()
```

Because that column holds a single value for all cells, the trainee should examine the quality of the query data and also repeat the mapping against another reference atlas.